At a small news agency, Daniel maintains a Model Context Protocol (MCP) server that fetches long transcripts. He wants the server to produce a short summary before returning each one, and a colleague suggests having the server ask the client to run the model call, as the `sampling/createMessage` request did.

That approach is the MCP Sampling feature, and specification revision 2026-07-28 deprecated it (SEP-2577). Sampling stays fully functional during the deprecation window, but an implementation that does not already support it should not add it now.

The suggested migration was to integrate directly with LLM provider APIs instead. For Daniel, this means his server calls a large language model provider's API itself when it needs a summary and puts the result in its response. Servers that already use Sampling have the same migration path.